**I'm defining a typed struct for Claude sign-in ID tokens. Which fields must be optional so that refreshed tokens still deserialize?**

Four claims never appear in an ID token returned by a refresh: `nonce`, `auth_time`, `email_verified` and `amr`. Mark all of them optional, or define a second type for refreshed tokens. This applies to signing in with Claude, which is in beta and can change.

Adjust your validation too. `nonce` echoes the value you sent in the authorization request, and a refreshed token doesn't have it, so don't check `nonce` there. Three of these claims can also be absent at sign-in: `nonce` if you sent none, `email_verified` when verification isn't confirmed, and `amr` when the person's sign-in method matches neither `otp` nor `fed`.